`RequestConfig` is what every option in the Anthropic Go SDK changes. Under the functional options pattern, a function in the `option` package returns a `RequestOption`, a closure that mutates the `RequestConfig`. Options given to `anthropic.NewClient()` apply to every request, and options given to one call apply there. Below, the single call overrides the client's header, with `params` standing for an `anthropic.MessageNewParams` value:

```go
client := anthropic.NewClient(
	option.WithHeader("X-Some-Header", "custom_header_info"),
)

client.Messages.New(context.TODO(), params,
	option.WithHeader("X-Some-Header", "some_other_custom_header_info"),
)
```